Tool list pagination means that a Model Context Protocol (MCP) server returns its tools over several pages instead of all at once. It affects both halves of wrapping such a server as custom tools in Claude Managed Agents (beta). When you declare the tools on the agent, declare every page. When the self-hosted sandbox worker lists the tools it will serve, it must list those same pages.